**Q: I just started with the TypeScript Agent SDK and my loop keeps receiving objects that aren't Claude's replies. What can a query actually send back?**

A query in `@anthropic-ai/claude-agent-sdk` can return many kinds of message, and `SDKMessage` is the union type that covers all of them. Its members include:

- Conversation and result types: `SDKAssistantMessage`, `SDKUserMessage`, `SDKResultMessage`, `SDKSystemMessage`, `SDKPartialAssistantMessage` and `SDKCompactBoundaryMessage`
- Hook messages: `SDKHookStartedMessage`, `SDKHookProgressMessage` and `SDKHookResponseMessage`
- Task messages: `SDKTaskStartedMessage`, `SDKTaskProgressMessage`, `SDKTaskUpdatedMessage` and `SDKTaskNotificationMessage`
- Others such as `SDKRateLimitEvent`, `SDKAPIRetryMessage` and `SDKPermissionDeniedMessage`

That list is partial, since the union has more members. To handle only assistant responses, check for `type: "assistant"`:

```typescript
function handle(message: SDKMessage) {
  if (message.type === "assistant") {
    console.log(message.message.content);
  }
}
```